**Do Managed Agents traces have their own model list?**

*We've got one agent on `claude-sonnet-5` and another on `claude-opus-4-8`, both through Managed Agents. I half expect agent features to be gated per model. Will only one of them show up in our tracing tool?*

Both agents are covered, provided you run them on a platform that lists OpenTelemetry for Managed Agents. Those platforms are the Claude API, Claude Platform on AWS, and Claude Models on Google Cloud (Anthropic managed), and on all three the Managed Agents support applies to all models. There's no shorter model list for agent tracing, so Claude Sonnet 5 and Claude Opus 4.8 qualify equally. The limit is by platform: the four other platforms list OpenTelemetry for the Messages API only.